**Before working on sensitive material in a deck**

Ravi trains new staff at his company on the software that they will use daily. During a session on building presentations with Claude, one attendee asks whether every kind of content can be treated the same way, or whether some material calls for extra care.

The guidance for Claude for PowerPoint is that users should follow their organization's data handling policies for sensitive or regulated content. The add-in can read an entire presentation, pull information from files uploaded with the plus button, and read from and write to tools like Google Drive, Notion or Confluence through integrations called connectors. Ravi tells the group to follow the organization's policies whenever the content that they work on in the add-in is sensitive or regulated.